The Anthropic SDK and the `ant` CLI (the Claude API's command-line tool) both locate credentials without being told where to look. They read the `ANTHROPIC_API_KEY` environment variable automatically. They also use the credentials from `ant auth login` automatically, but only while that variable is not set. This Python client is built with no arguments:

```python
import anthropic

client = anthropic.Anthropic()
```

A key left over in `ANTHROPIC_API_KEY` keeps the sign-in from being picked up automatically.